**Q: What does the Common Room plugin's outreach skill say never to put in a message, whatever the channel?**

The formats guide in the Common Room plugin's compose-outreach skill has an avoid list that applies to email, call scripts and LinkedIn messages alike. It says not to start with filler such as "I hope this email finds you well" or with defensive language such as "I know you're busy but...". It rules out multi-paragraph messages with multiple asks. Vague subject lines like "Following up" or "Quick question" are on the list too. The last item is fabricated familiarity, for which the guide's example is "I've been following your company for a while...".